Whether a turn handed to Claude Haiku 5.5 benefits from prior reasoning depends on who wrote it. Reasoning from Claude Opus 4.8, Claude Sonnet 5, Claude Haiku 4.5 or an earlier model is usable. Reasoning from any Claude Fable or Claude Mythos model, Claude Sonnet 5.5, Claude Opus 5.5 or Claude Opus 5 is not. In the second case the Claude API call gets a 200 in both `prefix_mismatch_behavior` modes while the `thinking` blocks are dropped as `model_binding_mismatch`. Such a move is called a downgrade.